A team wants its agent's rebuilt memory to emphasize coding-style preferences, leave certain notes untouched, and follow one layout from top to bottom. All three wishes are high-level guidance, and Claude Managed Agents accepts them when a dream (a research preview memory-curation job on the Claude API) is created. The guidance shapes what gets read closely, what is merged or dropped, and how the output store is organized. It goes in the optional `instructions` field, written `Instructions` in C# and Go.